Every request to the Claude Messages API is handled by a service that was rewritten in Rust after running in Python. Claude took part in that large-scale rewrite under the direction of two engineers, Arvin Aminpour and Bharat Mediratta. The pair talk about how they steered Claude through the migration in an Anthropic feature on the Claude Resources page, "Migrating the Messages API from Python to Rust."